During a long session, an amateur football league's fixtures agent rewrote its note about pitch availability. An organizer corrected the same note from the browser at about the same time, and afterwards only the organizer's wording survived.

This is how Claude Managed Agents (beta) resolves such a clash in a self-hosted sandbox. The note is a memory in a store attached with `access: "read_write"`. The agent's `write` and `edit` tools change only the local copy, which the worker on your host uploads when it syncs. The organizer's edit in the Claude Console changed the store. When a memory has changed in both places since the previous sync, the store's version overwrites the file at the next sync.

The agent's change is lost even though its tool call succeeded. Nothing informs the agent, so check the worker's log, where a warning is the only sign.